`TranscriptsStorage` and `SafeguardsStorage` are how the C# and Go SDKs spell the Admin API fields `transcripts_storage` and `safeguards_storage`. Java and PHP write them in lower camel case, as `transcriptsStorage` and `safeguardsStorage`. Both fields go in the request that attaches a customer's bucket to an already linked workspace (one tied to that customer's user profile) for Enterprise Frontier Safeguards (EFS). Whatever the language, the two fields in that request have to point to one and the same bucket.